**Keeping root rules in force in subdirectories**

A subdirectory's policy file can loosen what the root requires, because Claude Approvals lets the nearest `.claude/approvals.yml` decide. A parent policy file has two ways to limit that. It can mark a rule so that the rule keeps counting alongside the subdirectory's decision, or it can bypass the subdirectory's policy file. The first is written `nested: inherit` and the second `nested: bypass`, both values of the `nested` key.